**Q: My Zoom Video SDK app has a frontend and a small backend. I assume the signature should be created on the backend, even though doing it in the client would save a request?**

Your assumption is right. The best practices in the Zoom plugin's authentication reference, part of Anthropic's knowledge-work-plugins repository, recommend generating SDK JWT signatures server-side. These signatures are the authentication method for both the Meeting SDK and the Video SDK, so the advice covers either one.

The reference pairs that practice with a firm warning: "Never expose secrets in client code". For your app, that means the backend produces the signature and no secret appears in the frontend's code.